For a feature that writes short gift-card messages, an e-commerce developer figures the model needs no reasoning step and tries to switch it off. The Claude API answers with a 400 on Claude Opus 5.6, and lowering the effort setting changes nothing.

Thinking is always on for Claude Opus 5.6, Claude Sonnet 5.6 and Claude Opus 5.5. These three models reject `{"type": "disabled"}` with a 400 at every effort level, and they reject a thinking budget the same way. Two equivalent forms work: leave `thinking` out, or send `{"type": "adaptive"}`. How deeply the model thinks is set through `output_config.effort`. A Python SDK request for the gift-card feature:

```python
response = client.messages.create(
    model="claude-opus-5-6",
    max_tokens=1024,
    output_config={"effort": "low"},
    messages=[{"role": "user", "content": "Write a birthday gift-card message."}]
)
```